`inferenceGatewayOidc.resource` is an optional subfield that Claude Desktop v1.30096.1 (2026-08-13) added for third-party (3P) deployments. It sent an RFC 8707 resource indicator on gateway sign-in and on token refresh. The subfield was intended for identity providers that audience-restrict the access tokens they issue.